**Q: We based our managed settings on Anthropic's `settings-hipaa.json` example. Now we want Remote Control under the unified HIPAA configuration. Anything to change in that file?**

Yes. That example sets `disableRemoteControl` to `true`, and to allow Remote Control in Claude Code you must remove the key from your managed settings wherever it has that value. If you copied it into server-managed settings, delete it there as well.

This step comes in addition to an Owner turning on the **Cloud sessions** and **Remote Control** toggles at **Organization settings > Claude Code** for your Claude Enterprise organization. Once the setup is finished, ask developers to restart Claude Code so that it picks up the changes.